**Q: I ran the install for the fakechat plugin in Claude Code and the server isn't connecting. Am I right that I have to restart the session with some extra option?**

Yes. After running `/plugin install fakechat@claude-plugins-official`, you need to exit your Claude Code session and start a new one with the channel flag, `--channels`:

```sh
claude --channels plugin:fakechat@claude-plugins-official
```

The fakechat README is explicit that the server won't connect without this flag, so staying in the session you installed from, or relaunching with a plain `claude`, is not enough. On startup the server prints its URL, `fakechat: http://localhost:8787`, to stderr. Open that address in a browser to send messages to the session and read the replies.